**Keeping auto mode's server-side review behind a Bedrock gateway**

Auto mode in Claude Code has a server-side classifier review, and whether it survives a gateway depends on where the gateway sends traffic. Consider a gateway that takes Anthropic Messages requests from Claude Code and uses Amazon Bedrock as its upstream. Routing through the Converse API won't work for this purpose, because the review isn't supported there. To retain it, the operator directs the forwarded requests to Bedrock's InvokeModel API or to the Mantle endpoint.